**Is there anything in the Claude marketplace that helps with finding grants in New Zealand?**

Yes. Community Funding NZ is listed in the plugins section of the Claude marketplace and is made by All Too Human. It gives your AI direct access to a free database of more than 380 New Zealand community grant funders. The listing describes the purpose as searching those funders, along with their deadlines, priorities and application questions, "so your AI can find funders and draft applications." It therefore covers two stages of the work: identifying who might fund a project, and then writing the application to that funder.